**Reference card: Claude Message Batches API for Java developers**

The Message Batches API accepts many Messages API requests together and runs them asynchronously. This card collects its numbers and the Java SDK names needed to call it.

*Service terms*

| Item | Value |
|---|---|
| Endpoint | `POST /v1/messages/batches` |
| Price | 50% of standard prices |
| Typical completion | within 1 hour for most batches |
| Maximum processing time | 24 hours |
| Size cap per batch | 100,000 requests or 256 MB |
| Result availability | 29 days after the batch's creation |

The 29 days start when the batch is created, not when it finishes.

*Calls*

All three core operations hang off `client.messages().batches()`, where `client` is the SDK client.

| Purpose | Method |
|---|---|
| Submit a batch | `create(...)` |
| Fetch its current state | `retrieve(batch.id())` |
| Read its results | `resultsStreaming(batch.id())` |

*Imports*

The batch classes share one package. `StreamResponse`, the type that wraps the results, lives in a different one.

```java
import com.anthropic.models.messages.batches.BatchCreateParams;
import com.anthropic.models.messages.batches.MessageBatch;
import com.anthropic.models.messages.batches.MessageBatchIndividualResponse;
import com.anthropic.core.http.StreamResponse;
```

*Type to watch*

Each request in a batch holds its own message settings, and those settings have a dedicated type. The `.params(...)` method on `BatchCreateParams.Request.Builder` takes only `BatchCreateParams.Request.Params`, so a `MessageCreateParams` object does not fit there. The builder to start from is `BatchCreateParams.Request.Params.builder()`. It offers `.model()`, `.maxTokens()`, `.addUserMessage()` and `.addTool()` under the same names, so those calls carry over unchanged.